**I've spent the afternoon rewording my prompt because Claude Opus 4.8 keeps giving shallow reasoning on hard problems. What phrasing fixes this?**

Change the effort setting before you change the wording again. Effort is the parameter that trades Claude's intelligence against token spend. When Claude Opus 4.8 reasons shallowly on complex problems, the recommended fix is to raise effort to `high` or `xhigh` instead of prompting around the issue.

The same order applies if you're running hard workloads at `medium` and the model is under-thinking: raising effort is the first lever to pull. Prompting still has a role. If you need finer control than the effort levels offer, ask directly in the prompt for the depth of thinking you want.